**Deleting a user profile feels like admin work, but I can't find `DeleteUserProfile` among our CloudTrail Management events. Where is it?**

Look under Data events. For Claude Platform on AWS, CloudTrail classifies user profile actions as Data events, its class for high-volume, data-plane operations, and deletes are no exception.

The same class holds inference, batch, model, file, skill, and usage and cost actions. It also holds the Claude Managed Agents actions, apart from vault and webhook actions, which are Management events because they hold secrets. So `DeleteUserProfile`, `DeleteFile`, `DeleteSkill`, and `DeleteBatchInference` are all Data events, just like `CreateInference`.